**Q: Streaming is on, but our carousel tool still shows up in chunks instead of smoothly. What's going on, and can we fix it?**

That is the tradeoff of making UI components tools, as Anthropic's September 2026 commerce agents guide explains. Each top-level argument of a tool call buffers on the server for validation. The sub-components of a presentation tool (a tool the model calls to display UI) therefore arrive in steps even with streaming on, which affects perceived latency.

For a token-level stream, set this on the tool definition:

```
eager_input_streaming: true
```

The setting skips the buffering, and the server-side schema guarantee goes with it. You get finer-grained streaming, but the arguments are no longer guaranteed to match the tool's schema.